**Q: I thought MCP prompts and tools were totally separate things. Can a prompt actually tell Claude to use a specific tool?**

Yes. The text of a prompt on an MCP (Model Context Protocol) server can name the tool Claude should use. Claude Academy's example `format` prompt, written as a Python f-string for a document-management server, does this:

```python
prompt = f"""
Your goal is to reformat a document to be written with markdown syntax.

The id of the document you need to reformat is:

{doc_id}

Add in headers, bullet points, tables, etc as necessary. Feel free to add in structure.
Use the 'edit_document' tool to edit the document. After the document has been reformatted...
"""
```

The text states the goal of a markdown rewrite, supplies the document id, asks for headers, bullet points and tables where needed, and points Claude to the `edit_document` tool for making the edit.